Roughly half of Claude Sonnet 5's responses contained thinking in a triage test where nobody had asked for it. Anthropic's requests in that August 2026 answer-format measurement, run on 20 issues with prompt caching on, omitted any thinking setting and so relied on the model's default behavior. Leaving the setting out did not remove thinking from the token totals. Whenever a response included it, the thinking tokens were added to that response's output token count.